A plant nursery's care-advice service depends on identity tokens from another team, and malformed ones keep surfacing as failed Claude API logins. Its developer wants a quick local check before any token is sent.

The login uses Workload Identity Federation, where the JWT goes to `POST /v1/oauth/token` in the `assertion` field and comes back as a short-lived Anthropic access token. Three rejection causes are simple to test:

1. **Size:** the assertion may be at most 16 KiB.
2. **Subject:** the payload must include a `sub` claim.
3. **Key ID:** the header must include a `kid` that matches a key in the issuer's JSON Web Key Set (JWKS), its set of public signing keys. A header without `kid` is rejected.

Passing these three is not enough alone, since Anthropic also checks the algorithm, `iat`, `exp` and the rule's `match` block.